"Every new chat opens on Opus and I switch it by hand," a support lead tells Anjali, the administrator at an online furniture retailer. The team prefers Sonnet for drafting replies.

The retailer uses Claude Desktop on third-party (3P) with Amazon Bedrock. There, the `inferenceModels` key lists the models in the picker, and its first entry is the default model. New chats, tasks, and Code sessions start on the default model until a user picks another one. Anjali's list has `us.anthropic.claude-opus-5` first, so she changes the order:

```json
{
  "inferenceModels": [
    "us.anthropic.claude-sonnet-5",
    "us.anthropic.claude-opus-5"
  ]
}
```

`us.anthropic.claude-sonnet-5` is now the default model. `us.anthropic.claude-opus-5` stays in the picker for anyone who selects it.